`netsuite-suiteskills-workforce` is the Workforce skill included in NetSuite SuiteSkills, a plugin listed in the Claude marketplace. It is used for five named tasks: Payroll Clarity Readiness, Absence Management Advisor, Benefits Portfolio Monitor, Time Approval Review and Time Entry Creation. After naming them, the skill's description gives Claude an instruction, which reads "Select the matching runbook."